The `build-zoom-video-sdk-app` skill in the partner-built Zoom plugin, in Anthropic's knowledge-work-plugins repository, compares Zoom's two SDKs on four points. For UI, the Meeting SDK offers the default Zoom UI or a custom UI, while the Video SDK has a fully custom UI that the developer builds. For experience, the Meeting SDK delivers Zoom meetings and the Video SDK delivers video sessions. Branding is limited customization on the Meeting SDK and full control on the Video SDK. The Meeting SDK has full Zoom features; the Video SDK has core video features.